In Anthropic-hosted cloud sessions of Claude Code, the main conversation and auto-memory extraction stopped sharing one override as of version 2.1.323. Auto-memory extraction is now outside it, as is `/btw` in some sessions, while the main conversation remains governed by it. The override in question is `CLAUDE_AUTOCOMPACT_PCT_OVERRIDE`, whose scope in these hosted sessions was reduced by that release.